Ben, a freelance video editor who manages his studio's two Ubuntu machines, started installing Claude Desktop from a copied file when the laptop battery died. He decided to deal with it later. Now `apt` won't install anything, not even an unrelated tool.

The file was the offline package of Claude Desktop on third-party (3P) for Linux. When an install of that package from a `.deb` file is interrupted, the remedy is to run the install command again, from the folder that holds the file:

```bash
sudo apt install ./claude-desktop-offline.deb
```

If he used the `--no-install-recommends` variant because `apt` couldn't reach a mirror, that is the command to repeat.

Putting the job off has a cost. Until the install command runs again, `apt` installs nothing else on that machine, and that includes Ubuntu's security updates.